The Claude Tag API, which scripts and Terraform configurations call to manage Claude Tag settings, currently has beta status. Access is limited to Claude Enterprise organizations. Its beta header value is `experimental-claude-tag-2026-10-21`. Claude Tag read-only mode, which limits manual changes in claude.ai and Slack, is meant to protect the settings made through this beta API.